Quotation marks matter when you list a model gateway's model IDs for a self-hosted Claude Managed Agents server: every value must be quoted, just as in `inference.headers`. The list is a map whose keys are the IDs available to agents and whose values are the IDs the gateway wants to receive. You can't supply it through the environment, so edit the YAML settings file. The setting is `inference.gateway.model_map`, and the `gateway` inference provider requires it.